**`model` in a Claude Agent SDK `AgentDefinition`**

The optional `model` string overrides which model a subagent runs on. It takes either a full model ID or an alias such as `'fable'`, `'opus'`, `'sonnet'`, `'haiku'` or `'inherit'`. The alias `'inherit'` is special: it selects the model of whichever agent spawned this one. Leaving `model` out has its own rule, under which Claude Code chooses according to the subagent model order.

```python
from claude_agent_sdk import AgentDefinition

reviewer = AgentDefinition(
    description="Expert code review specialist.",
    prompt="You review code for security and performance.",
    model="sonnet",
)
```